A gym's class-scheduling bot, written in Ruby, has one branch that waits and retries and another that emails the owner when the monthly spend cap is reached. The email never goes out, because the retry branch is listed first.

In the Claude API Ruby, Java, and PHP SDKs, an error class also catches its subclasses, so the narrower class must come first. Ruby's `RateLimitError` also catches `EnforcedSpendLimitReachedError`. In Java and PHP, `RateLimitException` also catches `EnforcedSpendLimitReachedException`.

```ruby
begin
  # Messages API call
rescue Anthropic::EnforcedSpendLimitReachedError
  # spend cap: notify the owner
rescue Anthropic::Errors::RateLimitError
  # any other 429
end
```

The order matters because a spend-cap 429 keeps failing until access resumes. The Messages API marks it with the error code `enforced_spend_limit_reached`. Other APIs, such as Claude Managed Agents, don't add that code.